**`max_tokens: 0` and Message Batches**

`max_tokens: 0`, the setting that makes a Claude API request pre-warm the prompt cache without generating output, is rejected inside a Message Batches request. There are two reasons. Pre-warming is aimed at time-to-first-token, a measure that does not apply to batch processing. In addition, a cache entry written while a batch is being processed would likely expire before the follow-up request runs.